# If-then rules to run before requesting EFS

Enterprise Frontier Safeguards (EFS) is a beta form of Zero Data Retention (ZDR) for Claude's most capable models. The rules below use two other terms: PHI is protected health information, and a BAA is a Business Associate Agreement with Anthropic. Work through them in order.

**Rules that limit access**

1. If the organization processes PHI, accepting the terms on Claude Platform does not give it EFS. A BAA leaves that result unchanged.
2. If the organization has a BAA and the target is Amazon Bedrock or Claude Models on Google Cloud (Google managed), EFS is not currently available there.
3. If the company has both a BAA and Legacy ZDR, EFS belongs in a new organization. Nobody should confirm that the current organization is free of PHI, whether in the Verification Portal or through the account team.

**Rules for requesting access on Claude Platform, for the organization's own use**

4. If **Enterprise Frontier Safeguards** is missing from the Programs page in the Claude Console (`platform.claude.com/settings/programs`), apply for it.
5. If Anthropic has confirmed that the organization is eligible, an Organization Admin accepts the terms from that same Programs page.
6. If the terms are accepted, follow the EFS setup guide for the platform in use.

**A rule that never expires**

7. If a workspace uses EFS, PHI must not be sent to it. EFS is not a HIPAA-eligible service, and a BAA does not cover it.